Whether protected health information (PHI) may go into a Claude Code or Cowork feature under the Claude Enterprise HIPAA configuration depends on which of three coverage values the feature carries. Members may process PHI where the Business Associate Agreement (BAA) applies, and those features are marked "Covered." Features that members can use immediately or after an Owner enables them, but that the BAA leaves out, are marked "Not covered" and must stay free of PHI. Features that cannot be used while the configuration is applied are marked "Not available," which makes coverage moot.